A community radio station's runbook says to restart everything after any credential change, which interrupts the assistant that looks up songs in the station's music library. The volunteer maintaining it wants fewer restarts.

The library server reaches Claude through an MCP tunnel on Claude Platform (research preview), deployed with the Anthropic Helm chart, and its two credentials behave differently.

The server certificate needs no restart. The tunnel's proxy hot-reloads it from the mounted Secret, whether the chart's CronJob renewed it (programmatic access) or someone signed and applied it by hand. That runbook step can go.

A manually rotated tunnel token still needs one. After updating the `mcp-tunnel-token` Secret with the new value from the Console, run:

```bash
kubectl -n mcp-tunnel rollout restart deploy/mcp-tunnel
```

Do this promptly, because rotating in the Console invalidates the old token immediately.